When authentication fails in a Zoom integration, the app configuration is the thing to check first. Skipping that check and handling the problem as though it were an API failure is named as a common mistake. The advice comes from the Zoom plugin in the GitHub repository anthropics/knowledge-work-plugins, specifically from `/setup-zoom-oauth`, its skill for implementing and debugging Zoom authentication.